**Returning to an earlier Claude Code conversation**

Earlier Claude Code sessions can be brought back, because they are kept on the local machine and stored separately for each project directory. A developer who wants to choose among several past sessions starts Claude Code with the flag that opens a list, `claude --resume`. Someone who simply wants the latest session back, with no list involved, runs `claude --continue`.